**Q: I'd always thought storing a prompt in Claude's cache was billed like normal input. Is there a surcharge, and does it change with the lifetime?**

Writes carry a premium on the Claude API, and it depends on the TTL (how long the entry lives). A cache write costs 1.25× the base input price with the default 5-minute TTL and 2× with the 1-hour TTL, which you request like this:

```json
"cache_control": {"type": "ephemeral", "ttl": "1h"}
```

The 1-hour option keeps entries alive across gaps in bursty traffic, where a 5-minute entry would expire between bursts. In exchange, its doubled write cost means more reads are needed before it pays off. A prefix that is written and never read costs the premium and returns nothing.